**I have a Foundry resource and an API key, and I'd love to see the smallest Python script that sends Claude a message. What does that look like?**

Two steps cover it: build an `AnthropicFoundry` client from the Anthropic Python SDK, then call `client.messages.create`.

```python
from anthropic import AnthropicFoundry

client = AnthropicFoundry(
    api_key="...",
    resource="my-resource",
)

message = client.messages.create(
    model="claude-sonnet-5-6",
    max_tokens=1024,
    messages=[{"role": "user", "content": "Hello!"}],
)
```

Put your key in `api_key` and your Foundry resource name in `resource`. This request asks the `claude-sonnet-5-6` model, sets `max_tokens` to 1024, and sends one user message, "Hello!". The reply comes back in `message`. If `api_key` is omitted, it defaults to the `ANTHROPIC_FOUNDRY_API_KEY` environment variable.